**Q: I think the documentation sync example for Claude Code Action only leaves a comment saying which docs are stale, and a human does the editing. Have I got that right?**

No, the prompt asks Claude to make the edits and commit them. In the Documentation Sync on API Changes example from the Claude Code Action solutions guide, the prompt says that the pull request modifies API endpoints and lists four jobs:

```
1. Review the API changes in src/api and src/routes
2. Update API.md to document any new or changed endpoints
3. Ensure OpenAPI spec is updated if needed
4. Update example requests/responses
```

It also tells Claude to use standard REST API documentation format. The last instruction reads "Commit any documentation updates to this PR branch."